A tool denied by its bare name in a Claude apps gateway policy's `permissions.deny` is also disabled in Claude Desktop, since the gateway derives Desktop's disabled tools from those entries. To switch off additional tools for Claude Desktop, list them under `disabledBuiltinTools` in the policy's `desktop` block, which needs Claude Code v2.1.232 or later on the gateway server. The two lists are combined as a union, so leaving a tool out of `disabledBuiltinTools` does not bring back one that `permissions.deny` already disabled.